Three Claude API endpoints fall under the data handling rules of Claude Managed Agents, Anthropic's agent harness in beta:

- `/v1/agents`
- `/v1/sessions`
- `/v1/environments`

None of them is eligible for HIPAA, and that status extends to every Managed Agents sub-feature. They are also not eligible for Zero Data Retention (ZDR), with one exception: self-hosted Managed Agents under Legacy ZDR, where the whole service runs on your own infrastructure and you store the session data.